An analysis that needs a GPU can't get one from Anthropic's cloud, where Claude Science runs code by default. Two kinds of user-supplied hardware do offer GPUs. A connected server, lab machine, or cluster supports NVIDIA GPUs, plus Apple silicon GPUs once extra setup is done. A personal computer running Claude Science code supports both NVIDIA and Apple silicon GPUs, in each case with extra setup.